**Q: Tried to add https://auth.example.com as a gateway in Claude Tag. Got "That address is registered by a connected authorization server." But our token endpoint has a path, so it's a different URL?**

The clash can be with the audience, not only the token endpoint. In the **Connect a gateway** dialog under **Federated agent access**, this message means the address is a connected authorization server's token endpoint or audience. A server whose **Issuer URL** is the bare host `https://auth.example.com` uses that address as its audience. Sharing isn't allowed, because a token sent to the gateway could be replayed to that server as a grant.

Enter the host your gateway answers on. To give the address to a gateway instead, first click **Remove** in the server's row of the **Authorization servers** table.